**No earlier state to compare against**

A before-and-after comparison tool written by Élodie, a systems engineer at a logistics company, crashes on one record about the folders that staff may open in the Claude app. The "before" side is empty.

The record is a `claude_desktop_allowed_folders_changed` update from the Compliance API activity feed (`GET /v1/compliance/activities`). It covers the Claude Desktop folder lists for "Allow only the folders on the list", and its `previous_value` holds the lists immediately before the change. That field is null in three cases:

- No lists were saved before.
- The earlier lists could not be read.
- Another save of the lists happened at the same time.

In the second and third cases, the entry may record no real change. Élodie's tool should accept a null `previous_value`, show `current_value` alone (it is always set), and avoid labeling every such entry as a first-time setup.